**Custom single-cell QC beyond the command-line options**

Some analyses treat neurons differently from other cells, compute metrics and plots without filtering, change or skip steps, vary thresholds by subset, plug QC into a larger pipeline, or need criteria that command-line parameters cannot express. For these, the single-cell-rna-qc skill of Anthropic's Bio-Research plugin (anthropics/knowledge-work-plugins) supplies functions in `qc_core.py` and `qc_plotting.py`, reachable by running inside `scripts/` or putting that folder on `sys.path`.

```python
# Run from scripts/ directory, or add scripts/ to sys.path if needed
import anndata as ad
from qc_core import calculate_qc_metrics, detect_outliers_mad, filter_cells

adata = ad.read_h5ad('input.h5ad')
calculate_qc_metrics(adata, inplace=True)
```